**I've got the `anthropic` gem required in my Ruby file, but I'm not sure what object I'm supposed to call things on. Where do requests start?**

They start from a client object. In the Anthropic SDK for Ruby you create one with `Anthropic::Client.new` and keep it in a variable:

```ruby
anthropic = Anthropic::Client.new(api_key: ENV["ANTHROPIC_API_KEY"])
```

The `api_key` keyword argument carries your API key, which this line reads from the `ANTHROPIC_API_KEY` environment variable. That variable is also the default, so the argument may be dropped. From there, calls to the Claude API go through the client: `anthropic.messages.create` sends a message to Claude, taking `max_tokens`, `messages` and `model` as keyword arguments.